**OAuth works through the tunnel. How do I exercise the server itself?**

*Claude Enterprise, docs MCP server behind an MCP tunnel. Login went fine. Next?*

Test the tunnel with a tool call. Connecting the connector in claude.ai checks the OAuth sign-in: you authenticated with the authorization server, approved access, and the connector showed as connected. That result doesn't check the tools your MCP server offers.

Treat these as two questions with two tests. For "can a member sign in?", connect from your own connector settings on a device that can reach the authorization endpoint. For "do the tools respond through the tunnel?", have Claude call one of the server's tools. A connector pointing at a URL like `https://docs.abc123.tunnel.anthropic.com/mcp` has had its tools checked only after that call.